Whether a Code Review pull request review or an `/ultrareview` runs with workflows disabled depends, after the change in Claude Code 2.1.285, on who set the restriction. If the reviewing machine's own administrator set it by MDM or in the managed-settings file, the review stays off; otherwise it goes ahead. The setting in question is `disableWorkflows`.